**If my harness already has state files and git, is there anything left to say in the prompt about pacing?**

There is. For a long-running agent task, explicitly ask Claude for two things: to keep track of its progress and to focus on incremental work. One way to phrase it:

```text
Keep track of your progress as you go, and focus on incremental work.
```

The request matches how Claude's latest models stay oriented in extended sessions. They make steady advances on a few things at a time and don't attempt everything at once. That capability shows up especially over multiple context windows, where Claude works on a task, saves the state and continues with a fresh window.